The claude-automation-recommender skill has a quick reference, titled "Codebase → Plugin", that matches codebase signals to official Claude Code plugins. Three of its rows name language server (LSP) plugins: typescript-lsp is recommended for a TypeScript project, pyright-lsp for a Python project and gopls-lsp for a Go project.